Duplicate callbacks on rejoin are avoided by removing listeners, one of the cleanup duties of a Zoom Video SDK app on Windows. The app should also leave or end its session and release helper/client resources. Separately, SDK version compatibility deserves another check ahead of any deployment update. The partner-built Zoom plugin for Claude, in Anthropic's anthropics/knowledge-work-plugins repository, groups this advice in its Video SDK Windows runbook as step 5, "Confirm Cleanup + Upgrade Posture."